Heartbeats, a misbehaving proxy or a wedged chunked-encoding body can each make a response trickle in, and a raw-HTTP request for Claude Managed Agents events can then stay blocked indefinitely. Passing `timeout=(5, 60)` or `httpx.Timeout(120)` in Python does not prevent it, since every arriving byte restarts the clock. No built-in limit on total wall-clock time exists in `requests` or in `httpx`. What they offer is a per-chunk read timeout.